An OpenShell sandbox in the openshell-policy architecture (anthropics/claude-quickstarts) is created one per Claude Managed Agents session. It contains a supervisor with an L7 proxy (Landlock, seccomp, OCSF events); `ant beta:worker run`, which holds only the session token, passed on stdin by `on-work.sh`, and reaches only the session's own API routes; and the agent's bash and file tools. The tools send proposals to the supervisor via `policy.local`.